An error that begins `"thinking.type.disabled" is not supported for this model.` or names `"thinking.type.enabled"` comes from asking Claude Opus 5.5, Claude Opus 5.6 or Claude Sonnet 5.6 to turn thinking off or to use `budget_tokens`. No effort level makes either form valid, and for the two 5.6 models the 400 occurs on Amazon Bedrock too. Swapping in `{type: "between_tools"}` is no way around it on Claude Opus 5.6 or Claude Sonnet 5.6, which answer that with another 400. Leave the `thinking` param out and reduce `output_config.effort`.